**QA checklist time. Our Linked billing app isn't live yet. Is the approval just "sign in, pick an org, approve," or is there an extra step?**

There is one more. Until your app is live, the person who approves the link must also set a spend cap for your app. A pre-launch run of Linked billing (a Claude Platform OAuth beta feature) therefore has four actions on the approval page: sign in to Claude if needed, select the Claude organization to link, set the spend cap, and approve.

Your checklist should also cover who may run the test. Before the app is live, only people on its **Test users** list can link it, and your test user needs the Admin or Billing role in the test customer's organization.